**I called GitHub's token endpoint from my job and saved the whole response to a file for Claude federation. Is that file the token?**

No, the JSON Web Token (JWT) is the response's `value` field, so extract it before writing the file. In a GitHub Actions job that has `id-token: write`, the runner provides `ACTIONS_ID_TOKEN_REQUEST_URL`, the address to call, and `ACTIONS_ID_TOKEN_REQUEST_TOKEN`, the bearer credential for that call:

```yaml
- name: Fetch GitHub OIDC token
  run: |
    curl -sS -H "Authorization: Bearer $ACTIONS_ID_TOKEN_REQUEST_TOKEN" \
      "$ACTIONS_ID_TOKEN_REQUEST_URL&audience=https://api.anthropic.com" \
      | jq -r .value > /tmp/gha-jwt
```

The `jq -r .value` step leaves only the JWT in `/tmp/gha-jwt`. That JWT is what Workload Identity Federation exchanges for a short-lived Anthropic access token for the Claude API.